After a month of tuning, Dana's returns agent on the Claude API handles a typical request quickly. Yet a few shoppers each day still wait far longer than everyone else, and more tuning has not helped them.

Her work so far used latency levers such as token management, model choice, effort and thinking. These shorten p50 (the median task time) and p90 (the time within which 90% of tasks finish), but none of them bounds p99, the slowest one percent. The most extreme waits often come from erroneous runs: a call that stalls, a reply that runs on, or a loop that keeps looking things up.

Dana's agent needs explicit limits on its longest tasks. She can count tokens (`max_tokens`, a task budget), calls (a turn cap, a last-call message) or seconds (a timeout, a clock shown to the model) to decide when a task has gone on too long.